**How do I hook the GitHub MCP server up to a Managed Agent?**

Declare it on the agent. The CreateAgent body in Claude Managed Agents (beta) has a top-level `mcp_servers` array, and an entry gives a type, a name and the server's URL:

```json
{
  "mcp_servers": [
    {
      "type": "url",
      "name": "github",
      "url": "https://api.githubcopilot.com/mcp/"
    }
  ]
}
```

No two servers in the array may share a `name`, and an agent can list up to 20 of them. MCP authentication can come from vault credentials, which you attach when creating a session by passing vault IDs in `vault_ids`.